An engineer has built an internal assistant with the Agent SDK on macOS. The app sets `CLAUDE_CONFIG_DIR` to its own folder and excludes the `user` setting source. Messages that Claude sends it from her regular terminal sessions never get through.

These messages travel by Claude Code's cross-session messaging, and her terminal sessions use a different config directory from the app's. Claude Code v2.1.349 and later can refuse such messages when an app sets `CLAUDE_CONFIG_DIR` and excludes the `user` setting source.

For an Agent SDK app on macOS or Linux, the fix is to set `crossSessionInbound`, the setting that governs incoming messages, to `accept` in the SDK's `settings` option:

```json
{
  "crossSessionInbound": "accept"
}
```

She should use `accept` only if she trusts the sessions that can message the app.